Arjun has `uv` installed and an empty folder, and he wants to start writing a small Python weather service that an AI assistant can call. He pairs with a friend on Windows and needs steps that work for both of them.

They are setting up a Model Context Protocol (MCP) server project with the Python MCP SDK. On macOS or Linux, the sequence creates the project, makes and activates a virtual environment, installs the SDK and adds the server file:

```bash
uv init weather
cd weather
uv venv
source .venv/bin/activate
uv add "mcp[cli]"
touch weather.py
```

On Windows, the activation path, the quoting and the file command differ:

```powershell
uv init weather
cd weather
uv venv
.venv\Scripts\activate
uv add mcp[cli]
new-item weather.py
```

The server code then goes into `weather.py`.